Kwame teaches an evening statistics class for adults and wants more than full courses to point his students toward. He would like quick reference sheets, articles, and competitions too, and he is checking whether his assistant can fetch those kinds of material.

The DataCamp plugin for Claude lists a set of lookup tools named after different types of content. A tool here is a named action the plugin makes available to the assistant. The listed content tools include:

```
get_course
get_exercise
get_blog
get_certification
get_cheat_sheet
get_code_along
get_competition
```

For Kwame, `get_cheat_sheet`, `get_blog`, and `get_competition` match the reference sheets, articles, and contests he had in mind, while `get_course` and `get_exercise` match the core lessons. The plugin's listing says courses and exercises can be looked up by ID without signing in.